**Cleared `clear_at` system messages stay in the history**

A turn-scoped system message (Claude API beta `mid-conversation-system-clear-at-2026-08-21`) is cleared at the next user message. Once cleared, it renders nothing and costs no input tokens, yet it remains part of the record that `thinking` blocks are checked against on preserved-thinking models such as Claude Fable 5.2. Every earlier copy must therefore be replayed byte for byte. Rewording a sent copy, rebuilding it from current state, or deleting it is an edit that invalidates the thinking after it.

```json
{"role": "system", "clear_at": "next_user_message", "content": "Two retries remain."}
```